**How Claude Tag stores direct messages**

Claude Tag is Claude working inside a Slack workspace, and it keeps its own record of that work on Anthropic's side. A direct-message conversation with Claude is recorded the same way as a channel thread: as a session with a transcript, plus the notes Claude keeps for that conversation. Even the opening greeting is recorded. When a member first opens a direct message, Claude writes a welcome that suggests channels based on the member's recent public-channel activity, and that welcome runs as a short session stored like any other.

The transcript and notes follow the workspace the member messaged Claude from. Three events delete them: that workspace is disconnected, the app is uninstalled from it, or the Claude organization is deleted. Three other events leave them stored: the member selects **Disconnect** in Slack, the member's Claude account is deleted on a Team or Enterprise plan, or an Owner turns off direct messages.

Routines, the scheduled and run-once tasks that people set up with Claude, follow a different owner. A routine that a member created in a one-to-one direct message belongs to that member's Claude account, so disconnecting the workspace doesn't delete it. Removing the member from the Claude organization turns it off. To delete it, the member asks Claude in that same direct message.

Channel routines have one more route. Besides asking Claude in the channel where the routine was set up, an Owner can delete a channel's routine from the **Scheduled work** tab.